**The Claude GitHub App and private repositories**

The Claude GitHub App determines which private repositories appear for Claude Code cloud sessions when GitHub was connected in the browser. A private repository is listed only if the app has access to it. Install the app from github.com/apps/claude/installations/new on the account or organization that owns the repository, and grant it access to that repository. Alternatively, ask an organization owner to install or approve the app.